The lessons step of the matter-close skill, in the litigation-legal plugin of Anthropic's claude-for-legal repository, asks for two or three sentences. They should say what the team got right, what it misjudged, and whether intake should have flagged anything earlier. The skill calls for honesty because this is the part future counsel will reread. As it puts the point, "Misjudged likelihood — plaintiff firm was more aggressive than expected" is worth more than "resolved favorably."